**Q: My understanding is that workbooks from the dcf-model skill have only two tabs, with no tab of their own for the sensitivity tables. Correct?**

That's correct. The dcf-model skill in Anthropic's anthropics/financial-services repository tells Claude to create two sheets. The first, DCF, holds the main discounted cash flow valuation model. The second, WACC, holds the cost of capital calculation (WACC stands for weighted average cost of capital). Sensitivity tables go at the bottom of the DCF sheet rather than on a separate sheet, a rule the skill marks as critical. Its stated reason is that this placement keeps all valuation outputs together.